An e-learning company grades practice essays with several background workers, each registered in Okta. The platform engineer would rather grant Claude API access by a label of his own choosing than by each app's generated identifier.

Workload Identity Federation (WIF), which exchanges an Okta JWT for a short-lived Anthropic access token, supports this through custom claims. The usual federation rule for Okta matches the token's `sub` claim, which holds the service app's Client ID. Matching on something else takes one optional step in Okta and one change at Anthropic.

In Okta, open the authorization server's **Claims** tab and add a claim to the access token. In the Anthropic federation rule, match on that claim instead, using either the `claims` map or a `condition` written in Common Expression Language (CEL).